Searching the logs of a recipe-publishing pipeline for a failed download turns up nothing. The developer greps for the ID he sent, but the stored error shows an unfamiliar value:

```text
File not found: 0d3b8f72-6c1e-4a59-b2de-7f4c9a1e5b60
```

For a `claude_file_...` ID, the Claude Compliance API's 404 names the file by its underlying UUID and does not echo the ID from the request. Both the file endpoints and the generated-file endpoints return this body. He should log the requested ID next to each error, and branch on the status code and `error.type` (`not_found_error`), since messages might be reworded.

To learn what happened, he reconciles the ID against recent `claude_file_uploaded` or `claude_file_deleted` activities in the Activity Feed. One exception comes first: if the ID was taken from a message's `generated_files` array, he looks up the originating chat with Get chat messages instead.